A human resources manager at an aid agency is skeptical of claims that software saves time, and he asks what staff themselves reported after using it. The International Rescue Committee (IRC) ran feedback surveys for its Claude Enterprise pilot, in which teams used offline health dashboards built with Claude. Every health and measurement respondent reported working more efficiently. Half were saving four or more hours per month, and another 30% were saving two to three hours. When he repeats these figures, he should keep their basis: they describe surveyed pilot users, and they come from the respondents' own reports. They don't describe all IRC staff.